The Anthropic Console was redesigned by Anthropic to act as a single place where developers build, test, and iterate on an AI deployment with Claude and with their teammates. Anthropic announced the redesign in a post titled "Get to production faster with the upgraded Anthropic Console." That post stated that the upgraded Console was available to all users, who could log in to begin or read the documentation to learn more.